An HTTPS remote is the shared requirement on every supported host when you ship a change from a terminal with Claude Code's sandbox turned on. GitHub asks for that remote type. Azure DevOps, Bitbucket, and GitLab additionally call for auto mode, the permission mode in which Claude can work unattended, and a locked domain list set by an admin may block the push there. These are the sandbox conditions for the `/ship` pull request command.